Five minutes into her shift, a database engineer named Ines wants to know whose notes she is reading, which hours they cover, and what to do first. The top of a report built from the `oncall-handoff` template, part of Anthropic's claude-tag-oncall plugin, answers all three. The header looks like this:

```
Oncall handoff: <rotation> — <start> to <end> <tz>
Outgoing: <name>
Incoming: <name>
```

If the window is not over yet, the header is also marked "partial, as of HH:MM TZ"; otherwise that marker is left off. Directly below comes **Start here:**, one line holding the single most important item for the incoming oncall, with its next step and the thread link. The template allows one item there and never a list. Everything else waits for the later sections.